A publisher's lawyer is planning an engagement with a copy editor. Two of the three applicable tests point toward contractor status and one points toward employment, and he wonders whether a majority is enough.

Under the worker-classification skill in Anthropic's claude-for-legal repository (employment-legal plugin), a majority does not support the contractor label. The skill sets different thresholds for the two calls. Employee (W-2) applies when the facts support employment under "one or more applicable tests" for the relevant purposes. Independent Contractor (1099) applies only when the facts support that status under "all applicable tests" for those purposes. A purpose here is what a test governs, such as federal tax, state wage-hour rules or unemployment insurance.

With one applicable test supporting employment, the copy editor's proposed arrangement misses the 1099 standard and meets the skill's description of Employee (W-2).